A podcast-production tool launches a Docker container for each editing job from a small shell script. The IDs arrive inside the container, but the credential variable is empty and the agent's saved show notes never download.

In Claude Managed Agents self-hosted environments, `ant beta:worker poll --on-work` runs the spawn script once for every claimed work item and sends the item as JSON on stdin. It does not set `ANTHROPIC_WORK_SECRET`, the per-session credential that the worker also uses for memory stores. The script has to extract it from stdin, export it and forward it:

```bash
#!/bin/bash
ANTHROPIC_WORK_SECRET="$(jq -r '.secret // empty')"
export ANTHROPIC_WORK_SECRET
exec docker run --rm \
  -e ANTHROPIC_SESSION_ID -e ANTHROPIC_WORK_ID -e ANTHROPIC_ENVIRONMENT_ID \
  -e ANTHROPIC_BASE_URL -e ANTHROPIC_WORK_SECRET \
  my-sdk-worker-image
```

The image runs the SDK's `EnvironmentWorker` (Python, TypeScript or Go). The secret goes only into that session's sandbox and is never logged.